A botched migration wiped the saved tokens of a stargazing-planner app, and now one user wants the app detached from her Claude account. With no token to send, the developer needs a way to do it by hand.

Signing in with Claude (beta, Claude Platform) allows unlinking a sign-in connection, the lasting app-to-account link, by its ID. With the Admin role, the developer opens the app from the OAuth apps page in the Claude Console and then:

1. Finds the user's `sub` (from her ID token claims) on the **User events** tab and copies her most recent **Connection ID**.
2. Locates the row with that ID on the **Overview** tab.
3. Selects **Unlink** from the row's menu and confirms.

The unlink can't be undone. If the ID can't be found, the user can unlink the app herself on claude.ai.